A freelance translator spends most of her day fixing machine drafts that read stiffly or lose track of what the surrounding text is about. She asks whether a different model would leave her less to repair.

Lokalise, a localization platform, looked beyond raw performance metrics when it assessed Claude 3.5 Sonnet. It found that Claude delivered more natural and context-aware outputs, which led to higher acceptance rates and less post-editing effort for translators. Post-editing is the manual correction of a machine translation.

Lokalise CMO Etgar Bonar said in the company's case study on claude.com: "When we tested Claude 3.5 Sonnet, the results were clear—it was the most accurate model we'd evaluated, particularly for handling nuanced content and maintaining proper context for several language pairs." His claim about context covers several language pairs, so it may not extend to hers.